**I'm new to Mnemoverse's MCP Memory plugin. Someone mentioned it has "rooms", and I'd also like to know what it offers for removing things. Which tools should I look for?**

Look for six of the plugin's 12 tools. MCP Memory, which Mnemoverse describes as hosted persistent memory for AI agents, lists four room-related tools in the Claude marketplace: `memory_create_room`, `memory_invite_to_room`, `memory_join_room` and `memory_list_rooms`. Going by their names, they cover creating a room, inviting to one, joining one and listing rooms.

For removal there are two deletion tools, `memory_delete` and `memory_delete_domain`. The other six tools are `memory_write`, `memory_read`, `memory_list_recent`, `memory_feedback`, `memory_stats` and `vault_list`.